# House style guide: writing accurately about Claude API retention

These rules are for anyone drafting internal wiki pages about the Claude API.

**Name the arrangement in full on first use.** Anthropic offers three data handling arrangements for the Claude API: legacy zero data retention (Legacy ZDR), HIPAA readiness and Enterprise Frontier Safeguards (EFS ZDR). Two of the names contain "ZDR", so the bare abbreviation is ambiguous to a new reader.

**Expand quoted text correctly.** While EFS ZDR rolls out, Anthropic's documentation uses plain "ZDR" for Legacy ZDR unless the passage sits in the Enterprise Frontier Safeguards guide. Label EFS ZDR as beta whenever it appears.

**Write "might be eligible", not "is eligible".** A feature that has no need to store customer prompts or responses might qualify for ZDR. To state actual coverage, cite the feature eligibility table, which lists the API features under each arrangement.

- Avoid: "This feature stores nothing, so it is ZDR."
- Prefer: "Check the feature eligibility table for this feature's Legacy ZDR status."

**Do not invent a universal duration.** For features that must store data, Anthropic commits to retaining only what is technically necessary and purging it on the shortest practical time to live (TTL). It also aims to give customers control over how long data stays; keep the word "aims". Take specifics from the feature's own documentation page, which sets out what is held and, if a specific TTL applies, for how long.

**Link the right fallback.** For standard retention outside the three arrangements, point readers to the commercial data retention policy or the consumer data retention policy on privacy.claude.com.